**Where the Anthropic Terraform provider's documentation snippets are stored**

The snippets that appear on the reference pages in `docs` for the Anthropic Terraform provider also exist as files in its repository. A reader who sees a snippet on one of those pages and wants the matching file should open the `examples` directory of anthropics/terraform-provider-anthropic and look in two folders, `resources/` and `provider/`.